**Self-check: true or false on Claude PDF support**

Two terms appear below. A base64 source holds the encoded PDF inside the request. A `file_id` source refers to a PDF that was uploaded earlier with the Files API.

**1. "PDF support must be enabled before Managed Agents can use it."**
False. PDF support is always on in Managed Agents, exactly as it is in the Messages API.

**2. "Some Claude models lack PDF support."**
False. Every Claude model has it.

**3. "A Messages API request on Claude Models on Google Cloud (Google managed) can reference a PDF by `file_id`."**
False. That platform supports PDFs for all models through the Messages API, with base64 as the only permitted source.

**4. "Amazon Bedrock (bedrock-runtime) follows the same rule."**
True. All models there read PDFs through the Messages API, and the PDF has to be sent as base64.

**5. "On Microsoft Foundry, any deployment can use a `file_id` source."**
False. Foundry offers PDF support on all models through the Messages API, but `file_id` sources work only with a Hosted on Anthropic deployment.

**6. "PDF support is HIPAA eligible however the file reaches Claude."**
False. The eligibility applies on the `/v1/messages` endpoint and covers PDFs sent inline through the Messages API. A PDF that goes through the Files API falls outside it.

**7. "A platform that accepts a `file_id` source thereby makes that PDF HIPAA eligible."**
False. Availability of a source type and HIPAA eligibility are separate matters. A `file_id` source means the Files API, which the HIPAA eligibility of PDF support excludes.